**Keeping the last few turns word for word**

A product may summarize old history on the client yet resend its last five turns exactly. On Claude Mythos 5.1 or another model with preserved thinking, the reasoning in those five turns was recorded against messages that the summary has now replaced, so it no longer matches the Claude API's check. The price recurs at every compaction in a rolling keep-last-N design. What the client sends for those turns is their text and tool calls, with all `thinking` and `redacted_thinking` blocks removed.